**Whose credential the Claude Tag Snowflake connector uses**

The Claude Tag Snowflake connector signs in to Snowflake with a credential that belongs to Claude itself, not to any person in the organization. It reaches the warehouse by calling Snowflake's HTTP API. This connector is separate from the personal claude.ai connectors that individual members have, and an admin adds it from the **Claude's connectors** tab in Organization settings.